In a streaming Messages API call, the response text can stream while a summary of Claude's thinking does not. The summary is instead held until its thinking block finishes, and then it comes all at once. According to Anthropic's changelog of Dec 21, 2026, this is how Claude Opus 5.6 and Claude Sonnet 5.6 behave.